The `updated_at` filters on `GET /v1/compliance/apps/sessions/remote`, the Claude Compliance API's list of cloud-run sessions, are limited to two lower bounds: `updated_at.gte` and `updated_at.gt`. The upper bounds `updated_at.lt` and `updated_at.lte` are not available. Both lower bounds work only with `order_by=updated_at`, and using them under another order returns a 400 `invalid_request_error`:

```text
updated_at filters require order_by=updated_at, which takes updated_at.gte and updated_at.gt.
```